**Deciding which latency levers to consider for a Claude API workload**

A lever is a kind of change that can shorten the wait, such as prompt caching, streaming, fewer model calls or shorter output. Most levers will not earn a place on any particular workload. The useful deliverable is a brief list fitted to the workload's shape, with a reason beside each entry, and it beats an exhaustive catalog. The questions below narrow the field.

**What does the code actually do?** Read the part that builds requests and the agent loop that repeats model calls and tool calls. Note the content each call sends and its caching status, the number of calls per task, the work done between calls, the output the model produces with thinking counted, and what appears on the user's screen in the meantime. Logs don't reveal these structural facts, and they determine the shape. A long prompt read again on every call points toward prompt caching, while many calls in one loop point toward making the loop more efficient.

**Is someone watching the response arrive?** If so, and the code doesn't stream yet, streaming goes on the list, with the note that its main effect is on perceived wait and its effect on total time is smaller. If the caller is a process that nobody watches, leave streaming off.

**Is the complaint about the usual wait or about outliers?** These two respond to different levers. When the trouble is a handful of unusually slow tasks, hold off on choosing levers until you know what makes those tasks slow.